The developer of a crossword-clue generator is assembling an upgrade checklist from forum posts and guesses. The app runs on Claude Opus 4.5, which Anthropic deprecated on November 23, 2026. He hasn't decided between the two recommended replacements, so he fears that he needs two checklists.

One guide covers most of the work. The Claude Opus 5.6 migration guide lists what to change when leaving Claude Opus 4.5 for `claude-opus-5-6`, and most of those changes also apply when the target is Claude Opus 5.5 (`claude-opus-5-5`). Since most isn't all, a second page matters: "What's new in Claude Opus 5.6" describes how the two targets differ.

He can build the checklist from the Claude Opus 5.6 guide now. If his organization can't meet Claude Opus 5.6's data retention requirement and moves to Claude Opus 5.5, he checks the list against those differences.